Names can change hands: after a rename or a deletion, someone else may pick up the same one. That is why a Claude API federation rule written with Anthropic's Terraform provider should identify its workload by ID wherever it can. List the repository, the owner, the branch or environment and the triggering event under `claims`. Where the issuer's subject format is always the same, the rule can use a `subject_prefix`.